`GET /v1/compliance/organizations/{org_uuid}/users` is the Claude Compliance API endpoint titled "List organization users". It lists the current user members of one organization. The organization is identified in the URL by the path parameter `{org_uuid}`, which is followed by the segment `users`.

```
GET /v1/compliance/organizations/{org_uuid}/users
```